While reviewing a colleague's work on a cosmetics store's assistant, a senior engineer notices that it offers certain tools only for certain customer messages and lets a cart update skip the usual checks. The `/add-commerce-flow` command in the commerce-builder plugin (anthropics/commerce-agents) sets three wiring rules that apply here.

First, a tool keeps a permanent slot in the registry, whatever the request; the commerce-prompt-caching skill covers this rule. Second, a write tool goes through the role's gates. Third, a presentation tool, such as `present_products`, goes through enrichment. The commerce-trust-safety and commerce-ui-tools skills cover the last two.

On the Python path, where the project imports the reference's executor, the gates and enrichment both come with that executor. The reviewer asks for the tools to stay registered for every request and for the cart update to pass through the gates.